The `chunk` field of a `jamescalam/ai-arxiv2-chunks` record contains one piece of a paper's text. This Hugging Face dataset feeds the agent in "Claude RAG agents with LangChain v1", the Claude Cookbook tutorial from March 14, 2024. Next to the text, a record carries identifiers (`doi`, `chunk-id`, `id`) and descriptive fields including `title`, `summary`, `source`, `authors`, `categories`, `published` and `updated`. For example, the record with `id` `2401.09350#1` has `chunk-id` 1 and the title "Foundations of Vector Retrieval".